**Our non-coding Claude agent reads 72% of its input from the prompt cache. I figured only coding agents get into the nineties. Fine as is?**

A 72% share deserves investigation. Below about 80%, look for something that is breaking the cache. High shares aren't limited to coding: in Anthropic's data from a full day of real traffic, the top 10% of agent loops, coding or not, read 94% or more of their input from the cache. The median loop read 84%. A second check applies late in a run, because a well-built loop deep in a task pays full price on under 1% of its input. Compare your late turns with that figure as well as your daily share.